Test fixtures for a veterinary appointment reminder service would be shorter, its Java developer thinks, if each request were a bare holder object with all values passed in one constructor call. Instead, every fixture is a chain of method calls.

The Anthropic Java SDK does not use data classes, and compatibility is the reason. Adding a new field to a data class is not backwards compatible, and the SDK avoids introducing a breaking change each time a class gains a field. Requests to the Claude API are created with the builder pattern, where each value is set by name:

```java
MessageCreateParams params = MessageCreateParams.builder()
    .model(Model.CLAUDE_OPUS_5_6)
    .maxTokens(1024L)
    .addUserMessage("Write a reminder for Biscuit's checkup")
    .build();
```

If the fixtures feel repetitive, the developer can wrap this chain in a small helper method inside the test code and keep the SDK's builder underneath.